**The "Revoke the old token" stage of an MCP tunnel replacement**

**Revoke the old token** is the closing stage of replacing an MCP tunnel connect token in Claude Enterprise. It begins only when no install of the tunnel stack uses the old token, and it has two steps in a fixed order:

1. An Owner (Owner or Primary Owner) revokes the old connect token.
2. You delete the old Secret in each cluster that received a new Secret for the new token.

Once step 1 is done, don't roll back to a revision that names an old Secret.